Marta, a QA lead at an online furniture retailer, worries that their test set never exercises the case where the order-lookup subagent passes an order id to the refunds subagent. If a redesign drops that handoff, nothing would flag it.

Anthropic's single agent loop kit brings such gaps to her attention in the check-in after Step 1: Baseline. A chain is a set of agents that run together in production; a break is a kind of failure a change can cause, such as a lost rule, an unwanted write or a lost thread. The check-in lists every chain and every type of break the eval does not cover, and beside each one, the task that would be added for it. The gaps that the next change touches come first. Marta therefore sees at the top whichever missing tasks matter for the change about to be proposed.